**I believed the clear confirmation always follows whichever refusal message I got. Any exceptions?**

There is one. On the Security posture page in claude.ai, the confirmation does not depend on the refusal message when all of these hold:

- The attestation's value is Accepted risk or Failed.
- It is on an automatic control.
- A note on it says that it is not in effect because the control's check passes.

The confirmation then says that any comment saved with the attestation will be deleted and that clearing cannot be undone. For an accepted risk, it says "reason" in place of "comment." It does not add the sentence "Clearing also deletes any comment that couldn't be loaded," even if you got the message about an unloaded comment.